A scheduled task in Claude Desktop on 3P can keep its project's chats and tasks from being deleted under a retention period, but it loses that effect while scheduled tasks are switched off for the organization. The scheduled tasks themselves survive the switch-off and resume once scheduling is allowed again. The managed-configuration key whose off state causes both results is `scheduledTasksEnabled`, shown in the app as "Allow scheduled tasks".